### `event.stop_reason.type` on idle events

`event.stop_reason.type` tells a Claude Managed Agents client why a `session.status_idle` event was emitted. The value `"requires_action"` means that the session is waiting on the client, so the turn has not ended and a loop handling custom tools must continue to read the stream. An idle event with any other stop reason is the loop's signal to exit. In Python:

```python
if event.type == "session.status_idle":
    if event.stop_reason.type != "requires_action":
        break
```